A team on Amazon Bedrock waits for Bedrock's release schedule to deliver new Claude features, and it can use only the betas Bedrock supports. It enables them in the InvokeModel body's `anthropic_beta` field on `bedrock-runtime`, or in the `anthropic-beta` header on `bedrock-mantle`. When that team wants features typically on the day the Claude API gets them, with betas passed through in `anthropic-beta` headers, the AWS offering to consider is Claude Platform on AWS, keeping its feature limitations in mind.